**Explicit subagent invocation in Claude Code**

Explicit invocation means requesting a Claude Code subagent yourself when automatic delegation isn't enough. Three patterns escalate from a one-off suggestion to a session-wide default:

* **Natural language**: name the subagent in your prompt with no special syntax. Claude decides whether to delegate and typically does.
* **@-mention**: tells Claude to run the subagent for one task.
* **Session-wide**: the whole session runs as that subagent through the `--agent` flag or the `agent` setting.

A natural-language request looks like this:

```text
Use the test-runner subagent to fix failing tests
```